**Q: Tool search defers my SDK server's tools. Can I keep all of them in the first prompt without editing every tool definition?**

Yes. In the TypeScript Agent SDK, set `alwaysLoad: true` on `createSdkMcpServer()`, the function that creates an in-process MCP server. That server's tools then stay in the initial prompt instead of being deferred behind tool search.

```typescript
import { createSdkMcpServer } from "@anthropic-ai/claude-agent-sdk";

const server = createSdkMcpServer({
  name: "core-tools",
  tools: [searchTool], // a definition created with tool()
  alwaysLoad: true,
});
```

A per-tool setting also exists: passing `alwaysLoad: true` in the `extras` argument of `tool()` keeps that single tool's full schema in the initial prompt. The server-level option combines with the per-tool one.